The `e2e-tests/` directory of the anthropics/claude-agent-sdk-python repository on GitHub holds the end-to-end tests of the Claude Agent SDK for Python. These tests run against the actual Claude API, and their purpose is to verify real-world functionality. The README inside the directory carries the title "End-to-End Tests for Claude Code SDK", and the short form "e2e" in the directory name stands for end-to-end.